**`relay authenticated`: confirmation of the connect token**

`relay authenticated` is written to the log of the `tunnel-client` container in a Claude Enterprise MCP tunnel on Kubernetes, and it tells you that Anthropic accepted the connect token. This command searches the gateway pods in the `mcp-tunnel` namespace for it, and for `at capacity` lines too:

```bash
kubectl -n mcp-tunnel logs -l app.kubernetes.io/component=gateway -c tunnel-client --prefix --tail=-1 |
  grep -E "relay authenticated|at capacity"
```

The message doesn't vouch for the domain or certificate, which need a tool call.